To run Claude Mythos 5.2 or Claude Mythos 5.1 in Managed Agents with preserved thinking, which governs whether thinking blocks from earlier turns stay usable, a team has two listed platforms to pick from. Each also offers it for Claude Fable 5.2 and 5.1, Claude Opus 5.6 and 5.5, Claude Sonnet 5.6 and 5.5, and Claude Haiku 5.5, and each covers all nine models in the Messages API as well. Those two platforms are the Claude API and Claude Models on Google Cloud (Anthropic managed).